**Claude Sonnet 5's status messages during long agent runs are too long for our small activity panel. How do I reshape them?**

Tell the model what an update should look like, and show it. When the user-facing progress updates from Claude Sonnet 5 miss on length or contents, the remedy has two parts: an explicit description in the prompt, plus examples. For a narrow panel you might write:

```text
Keep each progress update to one sentence that says what you finished and what comes next.
Example: "Fixed the failing date parser test; now checking the export module."
Example: "Found three relevant files; reading the config loader first."
```

The same method works in the other direction, for instance if your users want updates with more detail about files touched or decisions made.